A freelance translator uses Claude Code through the Anthropic API to rework the text files of a long product manual. She wants a fast model that can hold the whole manual in one conversation, and she wonders whether her plan is too small for that.

Haiku 5.5 fits. On the Anthropic API, Claude Code runs Haiku 5.5 with a context window of 1 million tokens on every plan, so she needs no upgrade. The context window is the amount of text a session can hold at once. On that provider the `haiku` alias selects Haiku 5.5:

```text
/model haiku
```

The cost has a catch. Once the prompt of a Haiku 5.5 request is longer than 100K tokens, the per-token price goes up. Anthropic's pricing page lists both rates, and she should check them before loading the full manual.